A front-end engineer notices that a button label reads oddly in the German build. He wants to find every place the phrase appears across the company's apps, mark those entries for attention, and get the question to the people who translate and review them.

Smartling, the translation management platform his team uses, holds such pieces of text as strings. Through the Smartling MCP server in the Claude plugin marketplace, users can search, tag and review strings across their projects. The same server lets them raise, track and resolve string issues and quality questions between reviewers and linguists, the language professionals who do the translation. He can therefore search for the label, tag the matching strings, raise an issue about the wording, follow its progress and resolve it once it is settled, working from his AI assistant throughout.